**Q: Get Federation Rule in the Claude API: what goes in the URL, the rule's name or an ID? What format?**

Use the ID. The endpoint has one path parameter, `federation_rule_id`, which is a string holding the ID of the federation rule. Federation rule IDs start with the prefix `fdrl_`, for example `fdrl_01SDCCSbTxrXDpWc1phhtcfK`. A request for that rule looks like this:

```
GET /v1/organizations/federation_rules/fdrl_01SDCCSbTxrXDpWc1phhtcfK
```

A rule also has a separate `name` field, such as `prod-deploy-pipeline`, which appears in the response, but the path takes the `fdrl_` ID. Authenticate the call with an OAuth access token that has the `org:admin` scope, since Admin API keys are not accepted.